Opening a second terminal on the tunnel host, or returning after the machine has rebooted, means setting a variable before using `docker compose`. The compose file for Claude Platform MCP tunnels (research preview) holds no fallback value for the tunnel token; it takes whatever the host environment provides, as the cloudflared service entry from the manual flow shows:

```yaml
environment:
  - TUNNEL_TOKEN
```

Export `TUNNEL_TOKEN` anew in that session, then run the Compose commands.